**When a newer Claude Code replaces a running Remote Control server's file**

A newer Claude Code version can replace the program file that a running `claude remote-control` server started from. New sessions then use the newer version and normally need no restart, while the server itself only moves over once you stop it and rerun the command. Installations on network storage are different: restart immediately and follow the steps for installing on network storage. The server's terminal flags this situation with "The program file this Remote Control started from is gone".